The trade-study-report skill in Claude for Manufacturing holds that ruled-out options need their cause stated in the decision memo, not just their absence. According to the skill, an option that simply disappears with no stated reason "invites the review to re-litigate a question this skill already answered." Its standard is that a reviewer scanning the memo can tell why each non-winning option isn't the pick without re-deriving the answer from the comparison table.